Reusing a bearer token or a model ID from an existing `bedrock-mantle` integration (Claude in Amazon Bedrock) won't work for agents. Claude Managed Agents on Amazon Bedrock, in beta, is reached through a separate SDK client, which is `AnthropicBedrock` in Python. It relies on requests signed with AWS credentials and on inference profile IDs such as `us.anthropic.claude-sonnet-5-5`.